**Enabling ultracode through Claude Code configuration**

To enable ultracode (Claude's orchestration of dynamic workflows on substantive tasks) through configuration, don't write it as an effort value. `CLAUDE_CODE_EFFORT_LEVEL` won't take `ultracode`, and the persisted `effortLevel` setting won't either. Claude Code uses a separate boolean, which can go in an Agent SDK control request, in the settings given to the `--settings` flag, or in a settings file. The entry to add is `"ultracode": true`.